After a brief API error, an online shop's product photo assistant carried on chatting, but Claude never saw the retouched images' result. The code had caught the exception and moved to the next turn, expecting the SDK to remember what it had been given.

The assistant uses async tools with the SDK's helper for message threads, the beta Messages API feature (header `message-threads-2026-08-12`) that stores a conversation between requests. A call to the helper can fail before a response starts, and an API error counts as such a failure. The helper then drops the messages passed to that call, tool results included.

Hold on to each call's messages until a response starts. If the call fails first, send those messages again, keeping a late result in the first message and before any text.